**Q: A teammate told me that the plugin-dev guidance prefers hooks where an LLM makes the call over hooks that run a script. Is that right?**

A: Yes. The hook-development skill in the plugin-dev toolkit describes two Claude Code hook types, prompt-based hooks and command hooks, and it marks prompt-based hooks as recommended. A prompt-based hook uses LLM-driven decision making for context-aware validation, while a command hook executes a bash command. The skill writes a prompt-based hook like this:

```json
{
  "type": "prompt",
  "prompt": "Evaluate if this tool use is appropriate: $TOOL_INPUT",
  "timeout": 30
}
```

Check the event before choosing this type. The skill lists the supported events for prompt-based hooks as Stop, SubagentStop, UserPromptSubmit and PreToolUse.